Scheduling a youth soccer league means lots of trial calculations, which Claude performs by running code. The developer's script continues an interrupted job exactly once, yet big leagues get interrupted several times.

A bounded loop handles repeated pauses. The Claude Messages API can return `stop_reason` `pause_turn` when the server-side loop running server tools hits its iteration limit (default 10). This Python function resends the same `tools` and carries the container ID forward so files survive:

```python
def run_turn(client, user_query, tools, max_requests=5):
    messages = [{"role": "user", "content": user_query}]
    container_id = None

    for _ in range(max_requests):
        response = client.messages.create(
            model="claude-opus-5-6",
            max_tokens=4096,
            messages=messages,
            tools=tools,
            container=container_id,
        )
        if response.stop_reason != "pause_turn":
            return response
        messages.append({"role": "assistant", "content": response.content})
        if response.container:
            container_id = response.container.id

    return response

tools = [{"type": "code_execution_20250825", "name": "code_execution"}]
```

If all five requests pause, the last paused response is returned. With Resumable Messages (beta) enabled, continue with the resumption token instead.